Adding a skill, seeing which skills exist, fetching one skill and removing one skill are four separate jobs, and the Claude API gives each its own route:

```
POST   /v1/skills              (Create Skill)
GET    /v1/skills              (List Skills)
GET    /v1/skills/{skill_id}   (Get Skill)
DELETE /v1/skills/{skill_id}   (Delete Skill)
```

The first two use the bare collection path, while the last two place a skill's ID in the URL. Together these four routes form the skill-level endpoints of the beta Skills API.